**Anthropic's text watermark**

Anthropic's text watermark is a mark carried by text that Claude Fable 5.1 (`claude-fable-5-1`) and Claude Mythos 5.1 (`claude-mythos-5-1`) generate. It was announced with the launch of both models on September 1, 2026. Developers did not have to change their requests to get it, and their response handling could also stay as it was.